**Q: I thought an agent's service account always had to be tied to some employee. Is that what Jason Clinton means by the term?**

He means the opposite. In "Zero risk isn't the job: a CISO's guide to agentic AI," Anthropic's Deputy CISO defines a system service account as a self-contained, single-purpose, least-privilege identity that does exactly one thing for the business, with no human identity attached. It sits at one end of his agentic identity spectrum, and the human credential sits at the other. Clinton gives four examples of agents at the service account end: an incident-response agent, a ticket triage agent, an autonomous code reviewer, and Claude Tag, Anthropic's shared workspace agent.